**How to gather materials before running the law-student cold-start interview**

The setup skill of Anthropic's claude-for-legal law-student plugin asks for your study documents so that later skills can tailor their output. Collect them first, then run:

```
/law-student:cold-start-interview
```

1. **Expect one open request, then four categories.** The materials intake starts by asking you once to paste or link anything you have. It then goes through outlines (past outlines, flashcard decks, how you outline), graded work (graded essays, old papers, graded midterms or practice exams), exam prep materials (old exams, syllabi, casebooks, MBE question sets with answer explanations, bar prep course outlines) and class specifics (what a professor says they emphasize, study group outputs you trust).

2. **Find the most valuable items first.** Among exam prep materials, the skill ranks old exams from the same professor as highest signal. It calls graded essays with professor feedback "gold" for the writing and IRAC-practice skills. An outline from any subject is worth including, because its format transfers.

3. **Skip typing professor names.** The skill instructs Claude not to ask for them, on the view that entering a name at setup is friction with no calibration signal. A name printed on an uploaded past exam or syllabus will be used to match patterns.

4. **Count what you have.** The target is 10-20 items. With fewer than 10, your practice profile (the configuration file the interview writes) gets a `LIMITED DATA` flag and outputs are thinner. With 3 or fewer, it gets a strong `LIMITED DATA` caveat that skills will be generic until you add more.